**Questions and answers on monitoring with Pine Labs Payments Assistant**

*What is it?*
Pine Labs Payments Assistant is a plugin listed in the Claude marketplace. It joins Claude to a merchant's Pine Labs account so that questions on orders, transactions, settlements, subscriptions and success rates can be asked in plain language, with no need to hop between dashboards. Integration help for developers is part of it too.

*Can it tell me the state of a payment link?*
Yes. It retrieves a payment link's details and its current status. Links can be checked one at a time or gathered into a date-range report.

*How does it handle recurring payments?*
It reviews three types of record: subscription plans, subscriptions and subscription presentations. Results can be filtered by status, frequency, amount and date, so a team might ask for subscriptions of a given frequency above a certain amount.

*Does it report on performance?*
It checks the merchant's transaction success rate. The listing describes the period as "a recent window."

*Which tools work with payments data?*
Nine tools do:

- `get_order_details`
- `search_transaction`
- `get_settlement`
- `get_payment_link`
- `get_plans`
- `get_subscriptions`
- `get_presentation`
- `get_merchant_success_rate`
- `get_bin_details`